A solo practitioner has a free half hour before a client call and wonders whether that is enough time to teach a new legal plugin how he works. In Claude for Legal, this setup is the cold-start interview, a guided conversation that builds the practice profile a plugin's skills rely on. It takes 10–20 minutes per plugin, so one plugin fits in his window, while three may not.

He should have seed documents ready, because the interview asks him to point at examples that fit the plugin: a signed MSA (master services agreement), a playbook, or a prior review memo. The README says more seed material is better. If the call moves up, a quick start option lets him be productive in 2 minutes, and he can refine the profile later.